After years in freight logistics, a dispatcher has spotted a problem he is sure he can solve with software. He has no money to pay several developers, and he assumes the idea must sit in a notebook until he does.

That assumption is challenged in Anthropic's "The Founder's Playbook: Building an AI-Native Startup," which claims that in 2026 a good idea gets founders further than ever. Its reason is agentic coding, in which AI carries out the coding work. In the playbook's words, "Agentic coding compresses what used to take a team of engineers into work a founder can ship themselves." Under Anthropic's claim, the dispatcher's lack of an engineering team is no longer the obstacle it once was, since building work that called for several hires can become work he ships on his own.